**Q: Multiome data, RNA plus ATAC. How do I register it for MultiVI?**

The scvi-tools skill in Anthropic's Bio-Research plugin notes in its data preparation reference that RNA and ATAC can be held in separate AnnData objects or in MuData. For the MuData case, it reads the `.h5mu` file with `md.read` and registers it with `setup_mudata`:

```python
import mudata as md

mdata = md.read("multiome.h5mu")

scvi.model.MULTIVI.setup_mudata(
    mdata,
    rna_layer="counts",
    protein_layer=None,
    batch_key="batch",
    modalities={"rna": "rna", "accessibility": "atac"}
)
```

The RNA layer is `counts`, `protein_layer` is set to `None`, and `batch_key` names the batch column. The `modalities` dictionary maps `"rna"` to `"rna"` and `"accessibility"` to `"atac"`.